**An empty page of projects may not be the last**

A client that requests up to 20 projects from Anthropic's Compliance API may receive a handful, or none at all, while more records are still waiting. A pagination loop that stops on a short or empty `data` array can therefore quit too early. On `GET /v1/compliance/apps/projects`, where `limit` only caps the page size, the field to check for remaining records is `has_more`.